**Q: As I understand it, effort is locked in once a Claude Sonnet 5.6 conversation begins, and a different level means starting a new conversation. Right?**

A: No. Claude Sonnet 5.6 lets you change the effort level partway through a conversation with a feature called per-message effort. It is in beta on supported platforms, so confirm that yours is one of them before you build on it.

For background, effort is the setting in `output_config.effort`. Claude Sonnet 5.6 offers five levels and defaults to `medium`. With per-message effort, a conversation that began at `low` can move to `high` later, or the reverse. If you raise the level, try `max` last, because it can use many more tokens without a better result.